**Worked example: a scientist building a microscopy method**

The Parameter Fixation Strategy reference in Anthropic's bio-research plugin (scientific-problem-selection skill) asks scientists to fix one project parameter and let others float, that is, stay open to change. One of its illustrative cases is a researcher who says, "I'm building a new microscopy method; I'll find the most impactful uses". This is how such a researcher could move through three of its phases.

*Phase 5: choosing.* The researcher checks for a competitive advantage against the four sources that the reference lists: unique resource access, a rare skill combination, proprietary data or reagents, and a first-mover opportunity. The choice to fix the tool fits, because the reference recommends it for someone developing or mastering a technology. System and question float, which enables finding the best applications and comparing across systems.

*Phase 7: Scenario Planning.* The tool is now a fixed parameter, so the researcher plans for the case in which it becomes untenable. The template asks for four entries:

- **Why it's fixed:** the researcher is developing the method.
- **Risk if this fails:** what breaks.
- **Contingency:** what could float instead.
- **Alternative project:** the project that would follow from fixing something else.

*Phase 9: Literature Reality Check.* Three PubMed searches show how others handled the same decisions. The search of method papers speaks directly to this case, since it asks how technology developers chose applications and whether they fixed the tool and let applications emerge. The other two look at successful projects in the area (what they fixed, let float or pivoted from) and at failed or stalled ones, often described in discussion sections or preprints, to see whether they over-constrained.